**Who accepts `temperature`, `top_p` and `top_k` on the Claude API**

Three layers decide whether a sampling parameter works for Python code: the `anthropic` SDK's method signature, the API version that the request uses, and the model.

The SDK layer is the simplest. Version 1.x of the `anthropic` Python SDK took `temperature`, `top_p` and `top_k` out of its method signatures. That change is local to the SDK. API version `2023-06-01`, which 1.x sends, has not dropped them, and on that version each model determines the outcome. API version `2026-10-21` is stricter: it rejects all three for every model.

On `2023-06-01` the models fall into three groups.

| Models | Treatment of `temperature`, `top_p`, `top_k` |
|---|---|
| Claude Opus 4.7 and later Opus models | 400 for any request that carries one, default value included |
| Claude Sonnet 5.6, Claude Sonnet 5.5, Claude Sonnet 5, Claude Haiku 5.5 | Non-default values are rejected |
| Opus 4.6, Sonnet 4.6, Haiku 4.5, and Opus 4.5 until it retires on 2027-01-22 | Accepted |
| Older models still served on Amazon Bedrock and Google Cloud Vertex AI | Accepted; each platform sets its own retirement schedule |

The first two rows differ in one respect. For Opus 4.7 and later, the presence of the key is enough to fail the request. For the listed Sonnet 5-series models and Haiku 5.5, the rejection concerns values that differ from the default. A custom setting such as a tuned temperature is therefore usable only with the models in the last two rows, and only while the code stays on `2023-06-01`.